SharedArrayBuffer has to be available for HD video in the Zoom Meeting SDK for Web, and without it video stays stuck at low resolution. The Zoom plugin's troubleshooting guide, in Anthropic's knowledge-work-plugins repository, offers a diagnostic that logs two values:

```javascript
console.log('Cross-origin isolated:', window.crossOriginIsolated);
console.log('SharedArrayBuffer:', typeof SharedArrayBuffer === 'function');
```

Its solution is to add two headers, known as COOP and COEP:

```
Cross-Origin-Opener-Policy: same-origin
Cross-Origin-Embedder-Policy: require-corp
```